Mei has a deployment session stuck on a prompt asking whether it may run a command. She is busy in a second terminal and tries a shortcut: she asks Claude there to tell the first session that she says yes.

That won't clear the prompt. The note travels by Claude Code's cross-session messaging, which delivers text from one of her sessions to another. When it arrives, Claude Code tells the receiving Claude that the message came from another session and not from her. A message from another session never counts as her consent, so it can't approve anything and can't answer a pending permission prompt on her behalf.

Mei has to answer the deployment session's permission prompt herself. Messaging suits findings, status updates and decisions, such as letting that session know that a test run finished.